# Retry policy: which Claude Academy enrollment errors deserve another attempt

A client for the Admin API endpoint `GET /v1/organizations/academy/enrollments`, which lists members' Claude Academy course records, should sort failures into three groups.

## Wait, then retry: 429

A 429 means the organization sent too many requests. This endpoint enforces a limit of its own on top of the Admin API's rate limit, so a client that respects the general limit can still be throttled. Read the `retry-after` header, pause for that many seconds and repeat the request. Keep requests sequential, with only one in flight.

## Stop and change the key: 400, 401, 403

| Response | What is wrong | What fixes it |
| --- | --- | --- |
| 400 `this endpoint is not supported for this organization type` | The key's organization isn't a Claude Enterprise organization | A key from a Claude Enterprise organization |
| 401 | The key is the wrong kind, is disabled or deleted, or was sent only in part | The whole of an active Enterprise Admin API key |
| 403 `Missing required scopes. Got: {scopes} Needed: {scopes}` | The key has no `read:academy` scope | A newly created key with that scope |

The wrong kinds include a Console Admin API key and a Developer API key. Neither works here.

## Stop and investigate: 404

Two different causes produce an identical 404, so the response alone can't tell them apart, and an operator needs to check both:

- **The key is for a parent organization.** Replace it with a key created in claude.ai in the organization whose enrollments are wanted.
- **The organization has HIPAA readiness enabled.** The endpoint isn't available to such an organization, and there is no solution.

An alert for a 404 should name both causes, because a new key resolves only the first.